Your own HTTP client can carry an Anthropic SDK's requests to Claude, provided you supply it at the moment the SDK client is created. What you set depends on the language:

| Anthropic SDK | Setting |
| --- | --- |
| C# | `HttpClient` |
| TypeScript | `fetch` |
| Python | `http_client` |

TypeScript is the easiest to misremember, because its setting is called `fetch` and has no "client" in the name. The Ruby SDK doesn't follow this pattern, and its constructor `Anthropic::Client.new` takes a `proxy` option.